**Questions and answers: interrupted workers in math-proof's siege skill**

*What can cut a worker off during `/math-proof:siege`?*
The math-proof plugin's siege skill names three causes: a usage limit, an error, or the worker's turn limit. Any of them can leave an answer file half written.

*How is an unfinished answer recognized?*
By its last line. A finished answer to the query with stem {Q} ends with `=== END OF ANSWER {Q} ===`. The skill's bookkeeping script checks for that line; the orchestrating Claude session never does.

*Can the orchestrator resume the interrupted worker?*
No. The skill forbids reusing, resuming or sending a message to an earlier subagent. Every worker and every judge step is a new launch through the Agent tool, with `subagent_type` always set explicitly.

*Is the unfinished work lost?*
It is handed on. When the latest run of the script's `answers` command for that wave reports a query as "partial", the replacement worker's prompt points to DIR/{Q}.partial.md in the run directory, to be read after the task file.

*May the new worker rely on that file?*
Only on the parts that it can check itself. The prompt tells it to trust none of the file as established and to write its own complete answer to DIR/{Q}.answer.md, closing with the end line.

*How are workers launched?*
A whole wave, meaning one batch of queries, goes out in one message so that the workers run in parallel, and no subagent runs in the background. Relaunches of unanswered queries happen once, also together in one message.